Seasonal instructors at a ski resort are hired weeks ahead, and some back out before the snow arrives. The resort's scheduling app should offer each hire a place in the Claude Enterprise (claude.ai) organization, show who has not responded, and cancel the offer for anyone who drops out. Today a manager tracks this on sticky notes.

Invites in the Admin API handle all three steps. `POST /v1/organizations/invites` invites a person and sends them an invitation email. `GET /v1/organizations/invites` lists invitations and `GET /v1/organizations/invites/{invite_id}` reads a single one, which lets the app track status. `DELETE /v1/organizations/invites/{invite_id}` withdraws an invitation before it is accepted. Someone who has already accepted is a member, removed through `DELETE /v1/organizations/users/{user_id}` instead. The app's Enterprise Admin API key needs `read:members` for the `GET` calls and `write:members` for `POST` and `DELETE`.